**A plugin system nobody ordered**

You request a CSV export and receive a format registry, two additional files and options for outputs you never mentioned. Claude Opus 4.5 and Claude Opus 4.6 have this tendency toward surplus files, needless abstractions and unrequested flexibility. The remedy is explicit prompt guidance that keeps solutions minimal: allow only changes that are "directly requested or clearly necessary," and measure complexity by the least that the current task needs. Anthropic calls the behavior overeagerness and offers a sample prompt to minimize overengineering that is built on those two limits.